**Setup issued our server certificate. To redeploy with a corrected value, do I have to bother an Owner for a fresh setup token? And what if setup errors out?**

Not necessarily. On a Claude Enterprise MCP tunnel whose server certificate comes from the setup component, you remove the stored domain and run setup again. That holds even when the tunnel ID was the only wrong value. The run needs no valid setup token unless you got one for the correct tunnel.

If setup fails, correct the setup error, then repeat the same command, or repeat the sync if you use Argo CD. For a research preview tunnel in claude.ai, follow this only on release 3.0.0 or later.